Picture an engineer who is signed in to AWS as an IAM user, has a Bedrock bearer token exported in the shell, and is about to apply a configuration for Claude Managed Agents on Amazon Bedrock. Both details need fixing first. The identity should be an IAM role instead of the IAM user. The exported token makes the beta Anthropic Terraform provider stop when its block sets `platform = "bedrock"`, and the variable to remove is `AWS_BEARER_TOKEN_BEDROCK`.

```sh
unset AWS_BEARER_TOKEN_BEDROCK
```